**Bulk Photo & Video Upload for Etsy: What the Plugin Does**

Bulk Photo & Video Upload for Etsy is a plugin in the Claude marketplace, listed under claude.com/marketplace/plugins. Its main job is to take photos and videos from a folder and upload them to many Etsy listings. It can also set a listing's main photo and write alt text, the written description attached to an image.

When files go to many listings at once, each one has to reach the right product. The plugin's marketplace listing describes the sequence this way: "Claude matches each file to the right listing, you check the match, then the files are added." Matching is Claude's part, checking is the seller's part, and the upload comes only after both.

The same order appears in bulk-upload-photos, one of the skills included in the plugin. A skill here is a named task with a description of when to use it. This one uploads product photos to one Etsy listing or to many, and it matches each file to its listing first. The photos can come from a folder or from links. It is intended for a seller who wants to add, bulk upload or import photos to Etsy listings.

Alongside its skills, the plugin includes one connector, named Makebox, which connects to mcp.makebox.ai.